**A campsite finder that broke after one config edit**

Yesterday the campsite finder always opened by running its availability check. Today the same request fails with `invalid_request_error`. The only change was making that tool callable from Claude's scripts alone.

That edit moved the tool to programmatic tool calling, where Claude calls tools from code in a code execution container (tool version `code_execution_20260120` or later). A tool's `allowed_callers` field controls how it can be called, and the edit dropped `"direct"` from it. Meanwhile the request still names the tool in `tool_choice`. The Claude API rejects that pairing: `tool_choice` cannot name a tool whose `allowed_callers` omits `"direct"`.

Either of two fixes works. If the availability check must still be named in `tool_choice`, add `"direct"` to its `allowed_callers`. If it should stay script-only, remove it from `tool_choice` and let Claude call it from code.